**Retrospective: Why Our Vendor-Link Application Started Late**

Our coding-assistant vendor, whose product runs on Claude, asked us to apply to Anthropic for Enterprise Frontier Safeguards (EFS, in beta). Its link opens Anthropic's Verification Portal. We lost time before submitting, for four reasons.

**The wrong person tried first.** A developer opened the link with an individual account and a personal email address. Individual accounts can't apply. The applicant needs the Organization Admin role in the company's Claude API organization and in every organization already linked to it in the portal, and has to sign in with a work address on the company's domain.

**We asked Legal and Finance late.** Legal holds the legal name and addresses, the registration country, number and date, and the majority owner with any record of ownership. Finance had to find at least one publicly available figure (revenue, valuation, funding raised or number of employees) and name its source.

**Our cloud inventory was incomplete.** The application asks for the IDs of our other Claude organizations and of the AWS accounts, Google Cloud projects and Azure subscriptions that use Claude. For Google Cloud it wants project numbers, so that list had to be redone.

**Our security contact didn't qualify.** We had named a contractor with an outside email address. The contact must be reachable 24/7 and be on our own email domain.

One item cost nothing: our admin had already verified her identity in the portal, so she didn't need to supply a government ID and selfie.

The remaining wait is outside our control. Anthropic reviews every application, which can take several weeks, and the application is meant for established organizations that Anthropic can verify from public records.